The `date` field of a Claude Cookbooks `registry.yaml` entry is filled, under the `add-registry` command's instructions, with today's date in YYYY-MM-DD format. The command lives at `.claude/commands/add-registry.md` in anthropics/claude-cookbooks, and its template entry wraps the value in single quotes:

```yaml
  date: 'YYYY-MM-DD'
```

The `date` field is one of the six required fields that Claude generates for each new notebook entry.